**Claude Code is asking me "Trust /home/me/project? [y/N]" when I start an ultrareview. What am I agreeing to?**

That prompt comes from the `claude ultrareview` subcommand, which launches ultrareview, Claude Code's multi-agent cloud code review (a research preview feature). It appears in the form `Trust <folder>? [y/N]` when you run the subcommand in a folder you haven't trusted yet. Typing `y` trusts the folder.

Say yes only when you trust the code in that folder. Once it is trusted, git and Claude Code can run programs that the folder's git configuration and project settings name. If you answer `n`, press Enter, or press Ctrl-C at the question, the folder stays untrusted and the subcommand exits with code 1.